**Am I stuck in a worktree when Claude Code says "Worktree kept"?**

*I assumed that leaving a worktree means deleting it. Claude Code kept mine, so do I have to wait until it can be removed?*

No, leaving a worktree and removing it are separate actions. A worktree is a separate working folder that a session runs in, and Claude Code can report that it kept one with any of these messages:

- `Worktree kept: a <kind> is still running`
- `Worktree kept: teammates that started there`
- `Worktree kept: this session doesn't own it`

For all three, you can leave the worktree right away. Ask Claude to exit it without removing it, for example: "Exit this worktree but don't remove it." The worktree stays in place, and you are out of it.